Visitors to an aquarium scan a tank's code and read Claude's description of the fish as it is written. To hide the "still writing" badge, the Java developer polls a shared flag in a loop with short sleeps.

An async stream in the Anthropic Java SDK can report its own end. Chaining `onCompleteFuture()` after `subscribe()` yields a future for the end of the stream. Attach `whenComplete` to it: `error` is null on success and non-null on failure.

```java
client.async().messages().createStreaming(params)
    .subscribe(chunk -> {
        IO.println(chunk);
    })
    .onCompleteFuture()
    .whenComplete((unused, error) -> {
        if (error != null) {
            IO.println("Something went wrong!");
            throw new RuntimeException(error);
        } else {
            IO.println("No more chunks!");
        }
    });
```

Where the calling code should simply wait, `.onCompleteFuture().join()` returns when the stream is done.